Diego maintains automation scripts that launch Claude Code with `--bare` on a build machine. He expected each conversation to keep the instructions it began with, as his everyday sessions do, and noticed that the scripted ones did not.

Bare mode, which starts when he passes `--bare` or sets `CLAUDE_CODE_SIMPLE=1`, has a different default. In an ordinary session, Claude Code records the system prompt on the first request and reuses it until the conversation is compacted. Outside of cloud sessions, that recording stays off in bare mode unless he requests it with `--system-prompt-snapshot on`:

```bash
claude --bare --system-prompt-snapshot on -p --append-system-prompt "Always use TypeScript" "explain this function"
```

He needs the same flag when the environment variable, rather than `--bare`, selects bare mode. `--system-prompt-snapshot` requires Claude Code v2.1.257 or later, and before v2.1.268 it had no effect in sessions that don't fetch feature flags, such as those on Amazon Bedrock.